**I'm designing an admin panel on top of Claude Managed Agents with "Remove" and "Restore" buttons for agents. Which SDK calls back those?**

"Remove" can only map to `client.beta.agents.archive` in Python or TypeScript (`client.Beta.Agents.Archive` in Go), because agents in Managed Agents (beta) have no `delete` method. "Restore" has nothing behind it: there is no unarchive, and archiving is permanent. After the call the agent is read-only and new sessions cannot reference it, though existing sessions continue.

Drop the Restore button and put a confirmation step in front of Remove that says the action is irreversible. If the panel also lists Session Threads, expect the same gap in methods, since `sessions.threads` offers `archive` but no `delete`.